**Build, register, create, call, close: the Java tracing sequence for Claude**

Order matters when adding OpenTelemetry tracing to a program that uses the Anthropic Java SDK, because a call meant to produce spans has to come after the tracer provider is registered. The sequence runs as follows:

1. Build the provider with `SdkTracerProvider.builder()`.
2. Register it through an `OpenTelemetrySdk.builder()` chain ending in `buildAndRegisterGlobal()`.
3. Create the client with `AnthropicOkHttpClient.fromEnv()`.
4. Make the Claude API calls.
5. Run `tracerProvider.close()`.

Steps 3 to 5 look like this in code:

```java
var client = AnthropicOkHttpClient.fromEnv();
var message = client.messages().create(params);
tracerProvider.close();
```